A marketing analyst wants to share her campaign project with the whole Brand team, yet the team is nowhere to be found in Claude, so she has been adding colleagues one at a time. On Claude Enterprise plans, groups appear only on admin surfaces by default. An admin changes that in the Visibility settings section when creating or editing the group.

Three settings are offered. "Discover this group" lets members find the group by name, without exposing its members, spend limits, or role assignments. "Share resources with this group" lets members share resources such as projects, skills, and plugins with it. "See group members" lets members see who belongs, by name and email address.

For the analyst, the admin turns on discovery and sharing. The third setting can stay off if nobody needs to view the Brand roster.